**I'm new to building on Claude and curious what the development side was like for Jumpcut. How did they work on their prompts?**

Jumpcut's team used the workbench in the Anthropic Console. Dilip Rajan, Co-Founder and Head of Product, said in Anthropic's case study that the workbench "made it easy for the team to collaborate, iterate, and test the various prompts involved in the script breakdown process" for ScriptSense, the company's screenplay analysis product. He said prompt engineering went faster than with other LLMs Jumpcut had previously tested. The team also found Claude (the case study names Claude 3 Opus) "more responsive to detailed instructions and easier to steer."